**Q: Our support bot uses one product manual PDF for a two-week launch. I uploaded it to the Claude Files API from C# with a one-day expiry and planned to extend it as we go. Will that hold up?**

No, for two reasons. The expiry that you set with `ExpiresInSeconds` on `FileUploadParams` is fixed at upload and can't be changed afterwards, so there is nothing to extend. And once the file has expired, any message that references its file ID fails.

Work backwards from the last message that will need the manual, and pick a lifetime that reaches past it. Fourteen days is `ExpiresInSeconds = 1209600`, counted from the upload, so add margin if you upload before launch day. `client.Files` needs Anthropic C# SDK 12.41.0 or later and no beta header.